A consultant wants to watch a coding agent review a multi-agent support bot and change one part, without peeking at the prepared answers. She needs to know what to tell it.

The support-desk runbook in the GitHub repository anthropics/single-agent-loop-kit supplies a prompt to paste into Claude Code. It names the single-agent-loop skill in `../../skill` and says not to open `ANSWER-KEY.md`, `single_loop/` or `example-run/` until told to. Claude Code is told to run step 0, the audit, then step 1, reusing the existing eval. Once she says yes to the token estimate, it runs the baseline:

```bash
python3 evals/run_eval.py --variant baseline --reps 2
```

The first change is folding the `returns` subagent with step 3, on a new git branch. That version runs as variant v1 with the same reps, and baseline and v1 are then compared.